**`onMeetingStatusChanged()` never fires after `Join()` in the Zoom Meeting SDK for Linux. A colleague says the SDK needs a GLib loop running. True?**

Yes, your colleague is right. According to the Linux transcription bot guide in the partner-built Zoom plugin (anthropics/knowledge-work-plugins), callbacks in the Zoom Meeting SDK for Linux need a GLib main loop to work. The guide lists this symptom as "Callbacks Not Firing" and solves it by including `<glib.h>`, creating a loop and running it:

```cpp
#include <glib.h>

GMainLoop* loop = g_main_loop_new(NULL, FALSE);
g_main_loop_run(loop);  // Blocks until quit
```

Keep in mind that `g_main_loop_run(loop)` blocks until quit. The guide repeats the advice in its key takeaways: add a GLib main loop for callbacks to work.